# Design note: entry and exit paths of the TypeScript MCP tutorial client

The chatbot client in the Model Context Protocol (MCP) "Build an MCP client" tutorial starts its own server, so its TypeScript `main()` function has to manage the connection from launch to shutdown.

**Entry.** The server's start command arrives on the command line, and `main()` refuses to continue without one:

```typescript
if (process.argv.length < 3) {
  console.error("Usage: node build/index.js <server_command> [args...]");
  process.exitCode = 1;
  return;
}
```

**Body.** Given a command, `main()` connects, runs the chat, and cleans up. The API key check between the first two calls is omitted here:

```typescript
const mcpClient = new MCPClient();
try {
  await mcpClient.connectToServer(process.argv.slice(2));
  await mcpClient.chatLoop();
} catch (e) {
  console.error("Error:", e);
  await mcpClient.cleanup();
  process.exit(1);
} finally {
  await mcpClient.cleanup();
  process.exit(0);
}
```

The `cleanup()` method holds one statement, `await this.mcp.close()`. This shape follows the resource guidance for MCP clients: the connection stays open for as long as the server is needed and is always closed afterwards, with `finally` as a suitable place. Clients should also handle server disconnections.

**Keyboard exits.** The two key combinations behave differently:

- **Ctrl-D** closes the input. The chat loop ends as a result, and the client shuts the server down before it exits.
- **Ctrl-C** stops the client at once, through this handler on the `readline` interface `rl`:

```typescript
rl.on("SIGINT", () => process.exit(130));
```

Ctrl-D is therefore the key to press when the client should shut the server down on its way out. Typing `quit` at the prompt also ends the loop.